**Q: How do I measure whether PTC actually beats regular tool calling for my workload?**

Run the task both ways and compare. The Claude Cookbook tutorial on Programmatic Tool Calling (PTC, where Claude calls tools from code in the code execution environment), published November 24, 2025, tabulated API calls, total tokens and elapsed time in a pandas DataFrame in Python. The variables hold each run's measurements:

```python
import pandas as pd

comparison_data = {
    "Metric": [
        "API Calls",
        "Total Tokens",
        "Elapsed Time (s)",
        "Token Reduction",
        "Time Reduction",
    ],
    "Traditional": [
        api_count_without_ptc,
        f"{total_tokens:,}",
        f"{elapsed_time:.2f}",
        "-",
        "-",
    ],
    "PTC": [
        api_count_with_ptc,
        f"{total_tokens_ptc:,}",
        f"{elapsed_time_ptc:.2f}",
        f"{((total_tokens - total_tokens_ptc) / total_tokens * 100):.1f}%",
        f"{((elapsed_time - elapsed_time_ptc) / elapsed_time * 100):.1f}%",
    ],
}
df = pd.DataFrame(comparison_data)
print(df.to_string(index=False))
```

Each reduction is the traditional value minus the PTC value, divided by the traditional value, times 100. With `claude-sonnet-4-6`, the results were 85.6% for tokens and 1.4% for time.